Wei's MCP server has grown enough tools that it now returns them in several batches. The MCP Inspector web client shows one complete list, so she cannot tell where each batch ends.

The setting she needs is **Fetch Lists One Page at a Time** in the server's Server Settings. When it is off, list results are auto-aggregated across pages on connect, which explains the single list. When it is on, each list loads page 1 only and shows a **Load next page** control with an *N pages loaded* status, so she can step through the pages one by one.

For a reference to compare against, the Inspector's `test-servers/configs/pagination-http.json` fixture paginates 12 tools, resources and prompts into three pages each.